**`cleanupPeriodDays` and subagent transcripts (Claude Agent SDK)**

`cleanupPeriodDays` is the cleanup period that applies to subagent transcripts in the Claude Agent SDK. A subagent is a separate agent instance spawned by the main agent, and its transcript is the record of its conversation. These transcripts are written to their own files, apart from the main conversation, and they persist independently of it.